Three connected tools each hold a record of the same sales at a small pet-supply business: the accounting books, the payment processor and the online storefront. The operations manager knows only one should supply the revenue line and asks which, and what the other two are good for.

The report-builder skill in Anthropic's Small Business plugin gives a rule of thumb in its gotchas file. The books are the revenue source when they are connected. Processors supply fees and timing. Storefronts supply product-level splits.

The reason is double counting: a single Shopify order settled through Stripe and recorded in QuickBooks appears in all three systems, so adding them inflates revenue. Under the rule, QuickBooks provides the revenue figure when connected, Stripe contributes fee and timing detail, and Shopify shows the split by product. The report also states which system was chosen.